**My understanding is that Claude Code forgets everything between sessions unless I write it down myself. Is that so?**

That's not the case. Claude Code has a feature called auto memory, which Claude builds on its own while it works. It saves learnings so that they carry across sessions, and you don't have to write anything for that to happen.

Auto memory differs from `CLAUDE.md`, the markdown file you add to your project root and that Claude Code reads when each session starts. You supply the instructions in `CLAUDE.md`, such as coding standards or preferred libraries, whereas Claude is the one that builds auto memory.